**New here. People keep saying "agent" when they talk about the Claude Agent SDK. What does that word mean in this context?**

For the Claude Agent SDK, an agent is an application that gets a task done by working out its own steps and then calling tools to carry them out. Those tools do concrete things: reading files, running commands, or editing code. The key point is that the plan comes from the agent. You hand it a task, for example finding and fixing a bug in existing code, and it decides which files to read, which commands to run, and which edits to make. The Agent SDK, available in Python and TypeScript, is the library you use to build applications of this kind on Claude Code's tools and agent loop.